**Switching from the standard package to the offline package on Linux**

The standard-to-offline switch for Claude Desktop on third-party (3P) on Linux has three parts. Choose an offline package whose version equals the installed version or is newer. Install it with the normal offline installation steps. Then remove Anthropic's apt repository:

```bash
sudo rm -f /etc/apt/sources.list.d/claude-desktop.list /etc/apt/sources.list.d/claude-desktop.sources /etc/apt/sources.list.d/claude-desktop-updates.sources
```

Leaving the repository in place means `apt` keeps contacting `downloads.claude.ai`.